**After calling update on a Claude Managed Agents agent in Ruby, which version number should I be holding on to? Is the old one overwritten?**

Nothing is overwritten. An agent is immutable per version, so an update that changes the agent creates a new version instead of modifying the existing one. The new number comes back in the `version` field of the object that the update call returns:

```ruby
updated_agent = client.beta.agents.update(
  agent.id,
  version: agent.version,
  system_: "You are a helpful coding agent. Always write tests."
)
puts "New version: #{updated_agent.version}"
```

The call takes the agent ID first, then `version:` and the field being changed, which here is the system prompt (`system_:`, with its trailing underscore). To refer to the revised agent afterwards, use `updated_agent.version`.